Diego, a graduate student, wants to see from a terminal the raw request that fetches jobs for his self-hosted sandbox environment. He has an Anthropic API key and his environment's identifier stored in shell variables.

The request he is after is the Claude API's beta Poll for Work endpoint, which long polls for work items in the queue:

```bash
curl https://api.anthropic.com/v1/environments/$ENVIRONMENT_ID/work/poll \
    -H 'anthropic-version: 2026-10-21' \
    -H 'anthropic-beta: managed-agents-2026-04-01' \
    -H "Authorization: Bearer $ANTHROPIC_API_KEY"
```

The environment identifier goes in the path, and the API key travels as a bearer token in the `Authorization` header. With no `block_ms` query parameter, this call returns immediately if no work is available. Diego does not need it for regular use, because the pre-built environment worker in the SDKs and CLI invokes the endpoint automatically.